**A 5-minute timeout and a restart from page one**

Five minutes is the minimum client request timeout to set when restarting the read of a very large local session transcript through the Compliance API (Claude Enterprise organizations). The restart begins at the first page in the default oldest-first order, so the request omits both the `page` cursor and the `order` parameter. It is not guaranteed to work, because an oldest-first page may also be reported as too large. This procedure is the response to a 400 "page too large to read" error on a messages request that used `order=desc`.